**Q: What does `prefix_diff.py` actually show me?**

It lists the edits that your harness made to earlier content. In a Claude API preserved-thinking migration (for models such as Claude Fable 5.1, where rewriting history invalidates later `thinking` blocks), run it on a conversation's first-break pair: the pair of requests where the break first appears. It prints one attribution line for each edit, for example:

```
system[0] changed at char 78
messages[0] (user) content[0] (text) changed
messages[2] (user) content[1] (text) removed
```

Those three lines describe three separate edits: a changed system prompt block, changed text in the opening user message, and a text block removed from a later user message. Each corresponds to one site in the code.